Certificate errors in Claude Desktop on third-party (3P) with an LLM gateway have two origins. One is the chain of TLS certificates behind the gateway's address, and the other is a missing client certificate. `SSL certificate verification failed (UNABLE_TO_VERIFY_LEAF_SIGNATURE)` is an example of a chain problem. `No required SSL certificate was sent` can appear when the gateway requires a client certificate and Claude Code has none.